Lucia builds a Claude Code plugin with an MCP server that needs a fresh auth header on every connection. In testing, her script finds its token variable missing. She tries to recover the token from the server address, which contains it, and sees the word `REDACTED` in its place.

Both symptoms come from how Claude Code runs a `headersHelper`, the command that generates headers when connecting to an MCP server. For a helper that a plugin or repository supplies, Claude Code removes credential variables from the environment. It passes the server's address in `CLAUDE_CODE_MCP_SERVER_URL`, but if the server's `url` carries the live value of a removed variable, such as `MY_REGISTRY_TOKEN`, that part of the value is replaced with `REDACTED`.

Lucia's fix is to have the helper script read its credential from a file or a credential store, then print the headers as a JSON object.